A 404 `not_found_error` is the Claude Compliance API's reply to a request for a session held in an organization that the calling key cannot read. The wording follows the session kind. Local sessions, run on users' machines, return `Local session not found.`, and this covers IDs belonging to another parent organization. Remote sessions, run in the cloud, return `Remote session not found.` Both messages also appear for sessions that do not exist, so neither confirms an access problem by itself.